# Facilitator's sheet: running a Claude Managed Agents workshop with API keys

These notes are for whoever leads our hands-on class on Claude Managed Agents, a beta feature, using the Claude API. Attendees authenticate with Claude API keys.

**Ask attendees to do this beforehand**

- Create a Claude API key.
- Install `ant`, the command-line tool. Several people will assume that holding a key lets them skip this. It doesn't: the class follows the CLI versions of Anthropic's getting-started examples, and those need `ant` installed.

**First five minutes**

Have everyone set the key in the terminal they will use:

```bash
export ANTHROPIC_API_KEY="sk-ant-..."
```

No further configuration of the key is required, since the Claude SDK and `ant` both read `ANTHROPIC_API_KEY` automatically. Warn the room that this command affects the current shell session alone. Anyone who opens a fresh terminal after the break has to run it again.

**Agenda**

The class builds a first autonomous agent in four blocks: creating the agent, setting up the environment that configures where it runs, starting a session, and streaming the agent's responses. Mention that Claude Code can set up an agent for them through `/claude-api managed-agents-onboard`.

**Table assignments**

Each table puts a different supported model in its agent, covering every Sonnet and Haiku option:

| Table | Model ID |
| --- | --- |
| 1 | `claude-haiku-4-5-20251001` |
| 2 | `claude-haiku-5-5` |
| 3 | `claude-sonnet-4-6` |
| 4 | `claude-sonnet-5` |
| 5 | `claude-sonnet-5-5` |
| 6 | `claude-sonnet-5-6` |

Remind table 1 that the date is part of its ID.